To mark a Claude request as belonging to a particular end customer from SDK code or the `ant` CLI, pass the customer's stored `uprof_` user profile ID as an argument on the call. Raw HTTP requests to the Claude API use the `anthropic-user-profile-id` header for this purpose. The SDK and CLI argument is named `user_profile_id`, with casing that follows each SDK. A Python helper that receives the stored ID:

```python
def ask(client, profile_id, text):
    return client.messages.create(
        model="claude-opus-5-6",
        max_tokens=16000,
        messages=[{"role": "user", "content": text}],
        user_profile_id=profile_id,
    )
```